Diffing consecutive requests on the client is a fallible guide to preserved-thinking breaks in the Claude API, that is, to `thinking` blocks invalidated by changes to earlier conversation content. It produces false negatives when the change is invisible to it, for example media bytes behind a URL or an edit in a part of the request that the capture omitted. It produces false positives when it flags a change that the API tolerates. Ground truth comes only from the API's response.